An effort level, a reminder sent as a mid-conversation system message, and standing consent placed in an orchestration tool's description are each ordinary, documented parts of working with the Claude API. Combined, on a model and platform that support mid-conversation system messages, they let a session default to fanning work out to parallel subagents. The result is known as an orchestration mode, and no single API parameter turns it on.